# Worked example: a memory and the versions in its store

A developer using Claude Managed Agents for Amazon Bedrock already has a memory store and wants to work with its contents through the beta Memory Stores API. In the requests that follow, `{memory_store_id}` identifies the store, `{memory_id}` identifies one memory in it, and `{memory_version_id}` identifies one memory version.

She begins by adding a memory, then lists the store's memories. Both requests go to the same path:

```
POST /anthropic/v1/memory_stores/{memory_store_id}/memories
GET  /anthropic/v1/memory_stores/{memory_store_id}/memories
```

To read that one memory and then change it, she adds its identifier. GET retrieves the memory and POST updates it:

```
GET  /anthropic/v1/memory_stores/{memory_store_id}/memories/{memory_id}
POST /anthropic/v1/memory_stores/{memory_store_id}/memories/{memory_id}
```

Next she turns to memory versions, which have their own collection under the store. One request lists them, and a second fetches a particular version:

```
GET /anthropic/v1/memory_stores/{memory_store_id}/memory_versions
GET /anthropic/v1/memory_stores/{memory_store_id}/memory_versions/{memory_version_id}
```

If she decides to redact that version, she appends `/redact` to its path and switches the method to POST:

```
POST /anthropic/v1/memory_stores/{memory_store_id}/memory_versions/{memory_version_id}/redact
```

Deleting the memory is a different request with a different target. It returns to the memory's own path and uses DELETE:

```
DELETE /anthropic/v1/memory_stores/{memory_store_id}/memories/{memory_id}
```

Across the sequence, the store's identifier appears in every path. The update and the deletion name a memory through `{memory_id}`, whereas the redaction names a version through `{memory_version_id}`.